# True or False: Common Beliefs About the Anthropic Terraform Provider

Each statement below concerns the beta `anthropics/anthropic` provider.

**"Any project with Claude Managed Agents should adopt it."** False. Where Terraform isn't already in use, `ant apply` from the Anthropic CLI is the recommended way to manage those resources.

**"One argument selects the cloud."** True. `platform` is `"aws"` for Claude Platform on AWS, `"google_cloud"` for Claude Models on Google Cloud (Anthropic managed), and `"bedrock"` for Claude Managed Agents on Amazon Bedrock. The two AWS offerings have separate values.

**"`organization_id` is harmless to include everywhere."** False. The Claude API requires it, `"aws"` and `"google_cloud"` refuse it, and a `"bedrock"` block omits it.

**"Setting `workspace_id` switches workspaces on the Claude API."** Mostly false. The credential decides the workspace, and the provider stops when the optional `workspace_id` disagrees with it. From provider 0.2.0, an API key with no workspace scope does act in the workspace that `workspace_id` names, provided it is not an Admin API key.

**"My Claude API profile also works on AWS and Google Cloud."** False. On both platforms the provider uses the cloud's own credentials and refuses `profile`. The `"aws"` block sets `aws_region`, `aws_account_id` and `workspace_id`. The `"google_cloud"` block sets `google_cloud_project` and `workspace_id`.

**"Every resource is available on those two platforms."** False. Claude Platform on AWS and Claude Models on Google Cloud (Anthropic managed) both offer fewer resources, and the Terraform provider docs give the details.